**Q: I'm new to on-call. If we hook Claude up to our monitoring at the Walk level, it only investigates and a person still makes the call, right?**

That's right. For the Maintain stage, Anthropic's article "The path to an AI-native SDLC" describes Walk, the middle maturity level, like this: when a metric goes outside its normal range, a script starts Claude with read-only access. Claude investigates and writes an intent.md, the file that states what to build. The service owner or on-call engineer then decides whether to fix the problem now, schedule it or dismiss it. On the security side, Claude Security (beta) scans code regularly, checks its findings and suggests patches, which people review.